For a furniture retailer's support tool, an engineer wants an admin screen that shows all conversations Claude is currently holding on the server, lets staff open one, and lets them remove it. He has seen thread endpoints mentioned for Managed Agents and assumes they apply.

They don't. His app uses message threads (beta), which exist only on the Claude Messages API and are driven by the `thread` field on `POST /v1/messages`. A Managed Agents session thread is a different feature: it lives inside a Managed Agents session and has its own endpoints. For message threads there is no API to list, read or delete one.

The admin screen therefore has to be built on the retailer's own stored messages. The application needs that copy anyway, since it remains the source of truth for the conversation and resends it whenever the API can't continue a thread.